A wedding planner has vendors in three countries. One speaks a language that she doesn't, another is open only while she sleeps, and four more each need the same short question asked.

Popcorn, a plugin that connects a phone number to Claude and makes calls, addresses each of these. According to its Claude marketplace listing, Popcorn "can call in another language, timezone, or schedule multiple calls at once." She would tell Claude who to call and what she needs, naming the language, the time or the group of vendors in her request. One of the listing's sample prompts asks Claude to call a camera shop in Tokyo "when it opens". After she approves the plan, her Popcorn Assistant makes the call and she gets a summary.